Rashid teaches an evening programming class, and his students are building a loading bar for a Model Context Protocol (MCP) client. They have no server yet and ask for a realistic halfway-done message to feed into their code.

The MCP 2026-07-28 message that fits is the progress notification, `notifications/progress`, which reports on a long-running request. Rashid hands out this sample:

```json
{
  "jsonrpc": "2.0",
  "method": "notifications/progress",
  "params": {
    "progressToken": "oivaizmir",
    "progress": 50,
    "total": 100,
    "message": "Reticulating splines..."
  }
}
```

Here `progressToken` ties the update to the request that supplied `"oivaizmir"`, `progress` of 50 against a `total` of 100 puts the bar at its midpoint, and `message` supplies the caption. He reminds the class that `total` and `message` are optional, so their code must also cope with updates lacking them.